**Prompt Review: A Draft Retrieval Request for a Portfolio Analysis in Claude**

An analyst with the FactSet integration enabled drafted this first prompt for a portfolio performance review in Claude:

```
Using FactSet, get returns and prices for all my holdings.
```

**Comment 1: the data list is too thin.** Claude Academy's example for this workflow spells out what to pull for each holding. It asks for total returns over 1-month, 3-month, year-to-date (YTD) and 1-year periods, the current price with the 52-week high/low, and the latest quarterly revenue and earnings with year-over-year growth rates. It adds forward price-to-earnings (P/E) ratios, consensus analyst ratings and any recent earnings surprises. That list reaches beyond performance metrics to valuation multiples, fundamental growth indicators and forward-looking analyst sentiment.

**Comment 2: the next phase uses those fields.** The position-level requests in the Analyze phase rank holdings by YTD performance to find laggards, determine who beat or missed earnings expectations last quarter, and compare each forward P/E with the stock's 5-year average. The draft names no return periods and requests neither earnings surprises nor forward P/E.

**Comment 3: the portfolio is not described.** The example closes with context for Claude:

```
These holdings represent 60% of my portfolio with initial investments made in Q1 2024.
```

The revised prompt should state the analyst's own portfolio share and investment date in the same manner.

**Comment 4: "all my holdings" is a large first run.** Claude Academy recommends trying a workflow on a smaller dataset before moving to the full analysis. Name a few tickers for the test, as the example does with MSFT and AAPL.